Arm 1's score is the yardstick for the fixed harness in the three-arm protocol for Claude API preserved-thinking migrations, which apply to models such as Claude Haiku 5.5 and Sonnet 5.5+. Arm 3, the repaired harness run with `drop_block`, should score within noise of that existing baseline, which is clean only if its runs got no 400s from the check. Arm 2 is not the reference: it runs the unfixed harness with `drop_block` to show what losing invalidated `thinking` blocks costs in score and tokens.